**Q: We have several Claude organizations. I was going to submit an Enterprise Frontier Safeguards application from each one. Good plan?**

Don't do that. On Claude Platform, Claude Platform on AWS, and Claude Models on Google Cloud (Anthropic managed), a single application for Enterprise Frontier Safeguards (EFS, in beta) is made for the whole company. Submit it from the organization in which you intend to use EFS or the data retention exemption, which is the exemption for Covered Models, the models that require data retention.

Ask around first as well: if someone at your company has already applied, you shouldn't submit a second application. Government agencies are handled differently, in that each agency files its own application.